Whether the reply's text precedes or follows the components depends on the model that runs an agent from anthropics/commerce-agents. A Claude 5.5 model writes its text once the components are out, using a separate round for it. An earlier model puts the text before the components and lets the chips close the turn, a behavior that the repository's deployment guide labels `close_on_presentation`.